**Why members should push work before a Claude Code environment change**

A Claude Code cloud session can keep working until it goes idle and then lose the ability to run commands or access its files. That happens to sessions running in a personal environment (an Anthropic-hosted environment owned by one person) once a Team or Enterprise Owner has turned off personal environments. Members should therefore push their changes before the switch. While the setting stays off, no new session, cloud scheduled task run, or project thread can start in a personal environment, and Owners get no exemption.